**Q: How do I see which IP ranges my organization allows through the Claude API, and whether the restriction is actually switched on?**

One request answers both. The Claude API's beta IP Allowlist endpoints include an operation named Get IP Allowlist:

```
GET /v1/organizations/ip_allowlist
```

It retrieves the organization's IP allowlist and reports whether that list is enforced. Having a list and enforcing it are separate matters, so check the enforcement status as well as the ranges. The same path also accepts `POST`, but that method is Replace IP Allowlist, which overwrites the list. Use `GET` when you only want to read it.